ZDR, short for zero data retention, is not available for Claude Managed Agents, the beta Claude Platform product that runs agents on managed infrastructure. One exception exists: self-hosted Managed Agents under Legacy ZDR. A Managed Agents session is a stateful resource. It holds the conversation history on the server, and its transcript persists until you delete it. Include this retention behavior in the plan for migrating an agent from the Messages API or the Claude Agent SDK.